In the dsar-response skill of Anthropic's privacy-legal plugin, every citation is tagged with where it came from. Tool-retrieved citations keep `[Westlaw]`, `[issuing authority site]` or the MCP tool name; web-search citations remain `[web search — verify]`; and user-supplied citations remain `[user provided]`. Claude is told never to strip or collapse the tags. The skill prefers tiers to a single blanket "verify" tag because tiering surfaces the real verification work: "a reader who verifies everything verifies nothing."